An agent that triages bug reports keeps failing when it connects to the team's issue tracker, although the developer stored a token for that user and the session was created without complaint.

One thing to check in Claude Managed Agents (beta) is whether the stored token matches the server at all. Tokens for MCP servers are kept as credentials in a vault, a per-user collection attached to the session through `vault_ids`. Each MCP credential is keyed by its `mcp_server_url`. When no credential in the session's vaults matches the server by that URL, the platform still attempts the connection, but unauthenticated. If the server requires authentication, the attempt errors.

Compare the URL of the server the agent connects to with the credential's `mcp_server_url`, and confirm the right vault is in `vault_ids`. That URL is locked after creation, so a wrong one means archiving the credential and creating another.